**Q: How does the differentiation skill ground an ELA lesson in standards, with and without the Knowledge Graph?**

With the Learning Commons Knowledge Graph (KG) connected, Anthropic's `k12-lesson-differentiation` skill has Claude use the English language arts (ELA) part of `references/learning-commons-kg.md`. The KG is a Claude connector that provides access to academic standards. Without it, Claude is told to proceed from best knowledge and add the disclaimer footer to the teacher plan. The teacher's state matters too. When the state is known from Step 0 of the skill, Claude should use that state's ELA framework codes in all output and pass the jurisdiction in the KG call.